**Q: Can I get the Claude Enterprise security center results into a file that I can hand to an auditor?**

Yes. Open the security center in a web browser, select "Download report," and save it as a PDF to share with auditors. You reach the page from your account menu in Claude by choosing "Organization settings" and then "Security posture."

The report marks which security controls were checked automatically and which ones an Owner confirmed, so a reader can tell the two kinds of results apart. Be clear about what the file is when you share it: the checks compare your settings with Anthropic's recommended configuration, and the PDF isn't a security certification.